# Briefing: What Legal Customers Said About Specific Claude Models

Anthropic's Claude for legal teams page quotes several companies on the performance of named Claude models. Each statement below is the customer's own claim and applies only to the model version it names.

**Claude Opus 4.7**

Three companies commented on this model.

- Harvey reported a score of 90.9% for Claude Opus 4.7 on Harvey's BigLaw Bench and described it as the highest of any Claude model. It also said that the Harvey for Claude Connector brings its legal intelligence directly into Claude.
- Legora called Claude Opus 4.7 a step forward in reasoning for complex legal work. It named three improvements: stronger consistency across long documents, better handling of nuanced instructions, and improved reliability in high-stakes workflows.
- Solve Intelligence, which benchmarks frontier models on the hardest parts of patent work, judged Claude Opus 4.7 "a clear step up." Its benchmarks cover multi-step reasoning over long technical documents, chemical structure recognition and complex diagram interpretation.

**Claude Opus 4.8**

EvenUp spoke about PI law, which it said demands reasoning across large volumes of medical records and billing data. In EvenUp's words, Claude Opus 4.8 "delivers a new level of reasoning, reliability, and long-context performance." EvenUp said it adds proprietary PI data, domain expertise and purpose-built workflows on top.

**Claude Fable 5**

One customer said Claude Fable 5 "feels materially different." Its evidence came from a blind review of redlines, meaning marked-up edits to a document. The customer's lawyers found that Claude Fable 5's redlines matched or beat the customer's current model every time.